**Q: We're deciding whether to borrow the design from Anthropic's content policy enforcement cookbook. What kind of situation is it actually meant for?**

In that design, from the claude-cookbooks repository, Claude compiles a written policy into rules and extracts typed fields from each piece of content, and a plain-Python rule engine decides the verdict. The cookbook's README names four conditions under which the pattern fits:

- The policy belongs to you and it changes often.
- Verdicts must be explained to submitters or auditors.
- The same content gets checked again across placements (for example, a rule that applies "only in New Jersey") or across policy versions.
- The people who own the policy are not engineers.